The office manager of a small dental practice has been asked to tidy up the patient-enquiry list that the practice keeps in GoHighLevel. Before she adds anything to Claude for the job, she wants to know who built it and whether anyone has checked who they are.

The Claude marketplace lists a plugin called Contact Manager for GoHighLevel, and its page answers both questions. The maker is MakeBox AI, and the developer tier shown on the listing is Verified. Plugins marked Verified come from developers whose identity Anthropic has verified, so the label tells her that Anthropic has confirmed who MakeBox AI is. If she decides to go ahead, the listing page carries an "Add to Claude" button.